# Review notes on a third-party Claude Code marketplace

A team asked for a review of its plugin marketplace, the catalog from which Claude Code installs its plugins. The marketplace is named `claude-community` and is hosted outside `github.com/anthropics`. One plugin entry has an `npm` source whose `package` value is `github:acme/formatter`.

**Finding 1: the `package` value will be refused.** An `npm` source accepts a registry package (`name` or `name@version`) or a link to a tarball file. Claude Code checks this value before it fetches anything. Install, update, or load then fails with `An npm plugin source must name a registry package`, and the message names both the value and the reason, here `it is not an http or https link`. Since the formatter lives in a git repository, switch the entry to a `github`, `url`, or `git-subdir` source.

**Finding 2: the marketplace name is reserved.** `claude-community` is reserved for official Anthropic marketplaces. New users who run `claude plugin marketplace add` will see `Failed to add marketplace:` followed by a sentence such as:

```text
The name 'claude-community' is reserved for official Anthropic marketplaces. Only repositories from 'github.com/anthropics/' can use this name.
```

Adding it from a local directory is refused too. With a source other than GitHub or Git, the reserved-name sentence ends with `can only be used with GitHub sources from the 'anthropics' organization`.

**Requested change.** A third-party publisher who used a name before it became reserved has to rename the marketplace and ask users to re-add it from the publisher's source. Users who wanted the official marketplace of that name should run `claude plugin marketplace remove <name>` and add it again from the `github.com/anthropics` repository.